In schemas for Claude API structured outputs, `additionalProperties` is mandatory on all objects and takes only the value `false`. Setting it to anything else is unsupported. Because the rule covers every object, nested ones carry it too, whether the schema serves JSON outputs (`output_config.format`) or strict tool use (`strict: true`).

```json
{
  "type": "object",
  "properties": {
    "author": {
      "type": "object",
      "properties": {"name": {"type": "string"}},
      "required": ["name"],
      "additionalProperties": false
    }
  },
  "required": ["author"],
  "additionalProperties": false
}
```